**Q: I'm new to this. What do I install to write an MCP server in Python, and does my Python version matter?**

Install the MCP Python SDK, which is the official Python library for MCP. The Claude Academy course on building an MCP server sets it up in a new virtual environment with Python 3.11 or later, so check your version first and create a fresh environment for the project. Then run this command inside that environment, exactly as written, including the quotation marks and the `[cli]` part:

```bash
pip install "mcp[cli]"
```

After the install finishes, create a file named `server.py`. That file is where you create the MCP server, define its tools as Python functions, and start it.